After a six-month pilot wraps up, Daniel, an operations lead at a publishing house, is working through a cleanup checklist. One item says the pilot's workspace should no longer be among those attached to the company's telemetry destination.

Remove a Telemetry Destination Workspace, a beta organization endpoint in the Claude API, does this job. It removes one workspace from a destination's workspace list:

```
DELETE /v1/organizations/telemetry_destinations/{destination_id}/workspaces/{workspace_id}
```

Daniel substitutes the destination's identifier for `{destination_id}` and the pilot workspace's identifier for `{workspace_id}`. The path is identical to the one for adding a workspace to the list, and the HTTP method is what separates the two: POST adds and DELETE removes. To check the result, he can read the list with `GET /v1/organizations/telemetry_destinations/{destination_id}/workspaces`.